**Q: I'm writing the token check for our Bedrock proxy. What kind of token does Claude Desktop send, and what do I validate?**

By default, the proxy receives the OIDC ID token. With identity provider sign-in for Amazon Bedrock in Claude Desktop on 3P (third-party inference, Claude Desktop 2.7032.0 or later), the token arrives as `Authorization: Bearer` on each inference request. Your proxy must check that the token's `aud` (audience) equals your `clientId`, the value configured in `inferenceIdpOidc`.

Some proxies validate OAuth access tokens instead of ID tokens. For one of those, set `bearerTokenType` and `scopes` in `inferenceIdpOidc`.